**Q: I sent a follow-up message while my agent was in the middle of a long tool call and got nothing back until the call finished. Is Claude Managed Agents broken?**

Nothing is broken, because that is the default behavior. An ordinary tool call in Claude Managed Agents holds up the agent until the result arrives, and during that time the agent can't answer you or do any other work.

Async tools, a beta feature on select models, lift that restriction. With them, the agent continues its work and responds to your messages while its tool calls run. You enable them for one session at creation time by setting `async_tools` to `{"type": "enabled"}`.